An event organizer finds promising sponsors for a trade conference every few weeks, then loses track of them and repeats the same search. He wants to keep the companies he finds in one place and check on them as the months pass.

Crunchbase MCP, Crunchbase's private market data listing in the Claude marketplace, lets users build lists they can return to. A user saves companies while finding them, and in Crunchbase's words, "A search today becomes a pipeline you monitor over time." For the organizer, each round of searching adds to a saved set of companies instead of starting over. Four of the tools in Crunchbase MCP carry the list prefix:

```
cb_list_create
cb_list_add_entities
cb_list_get
cb_list_query
```

These four are part of the 16 tools that Crunchbase MCP exposes.